A writer who compiles a newsletter for programmers notices that Anthropic lists two dates for each city on its developer event schedule. She wants to explain to her readers why there is a second day and what to call it.

The second date belongs to Extended, an event that Anthropic added to Code with Claude, its series of developer events. The reason Anthropic gives is that more people wanted to come than the space could hold. In its own words: "Demand for Code with Claude outpaced the room — so we extended." The writer should attribute that explanation to Anthropic. She can also tell readers that Extended is a second event with its own audience, being just for independent developers and early-stage founders.